# Checklist: auditing a script that uses `claude --bare`

Bare mode is Claude Code's reduced-startup mode, turned on with `--bare`. Work through these checks for any script that relies on it.

**1. Confirm the Claude Code version.** Releases before v2.1.286 enforced the in-session limits only in part. Background tasks stayed available, every `--bare` session sent system reminders (notes Claude Code adds alongside prompts and tool results), and an interactive `--bare` session connected the MCP servers a normal session would. A script written against an earlier release may have depended on that behavior.

**2. Look for background work.** From v2.1.286, Claude can run neither background commands nor background subagents in bare mode, and the remaining features governed by `CLAUDE_CODE_DISABLE_BACKGROUND_TASKS` are off too. A command that reaches its timeout is stopped; it doesn't move to the background.

**3. Review settings files.** They aren't ignored. Claude Code reads them and their permission rules in bare mode. What doesn't run is a hook defined in `~/.claude/settings.json` or an MCP server defined in the project's `.mcp.json`.

**4. Inspect each `--add-dir` directory.** Bare mode handles its subfolders differently:

| Folder in the added directory | Bare mode |
| - | - |
| `.claude/skills/` | Loaded |
| `.claude/commands/` | Skipped |
| `.claude/agents/` | Skipped |

A script that expects custom commands or subagents to arrive through `--add-dir` won't get them that way while `--bare` is set.